**What passing the Console's check doesn't prove**

A missing refresh token for one linked customer goes unnoticed by the Claude Console when you disable operator-only authentication (billing by the operator service account without a customer's token) in Linked billing. So do customer access tokens whose requests don't work. Test both before making the change: a stored refresh token for each linked customer, and working requests with their access tokens. In the Claude Platform OAuth Beta Service, the Console's own check is confined to whether the app has a default workspace, `offline_access`, and `billing:attribution`.